From a shell, fetching one group's members from the Claude API takes a single curl command. Put the key in `ANTHROPIC_COMPLIANCE_API_KEY` and the group's ID in `GROUP_ID`, then run:

```bash
curl https://api.anthropic.com/v1/compliance/groups/$GROUP_ID/members \
    -H 'anthropic-version: 2026-10-21' \
    -H "Authorization: Bearer $ANTHROPIC_COMPLIANCE_API_KEY"
```

Here the key travels as a bearer token, following the word `Bearer` in the `Authorization` header. The endpoint this command calls is List Compliance Group Members.